**Preparing folders for a second tunnel stack on one host**

Suppose a Linux host already serves one Claude Enterprise MCP tunnel through Docker Compose, started from `mcp-tunnel`. Setting up a new stack under that name would replace the first stack's containers and could overwrite its files, so the new one needs another install name. On a host without that conflict, `mkdir -p mcp-tunnel/config && cd mcp-tunnel` makes and enters the deployment directory. From inside it, this command produces the folder owned by user and group 65532, named `data`:

```bash
sudo install -d -m 0700 -o 65532 -g 65532 data
```